# How to prepare Anthropic-held client credentials for a Claude connector

The authentication type `oauth_anthropic_creds` lets Claude sign users in to your remote MCP server with an OAuth client that you create and Anthropic holds. These steps cover the preparation.

**1. Confirm that your listing qualifies.** The label doesn't matter, since both **Community** and **Verified** listings can use this type. The URL option does matter. The credentials are tied to exact server URLs, so a listing with a URL pattern, where each customer enters their own URL, can't use them.

**2. Confirm that a user is involved.** Anthropic uses the credentials only for token exchange on behalf of users who consent, and those users go through your standard OAuth consent screen when they connect. A machine-to-machine `client_credentials` grant, in which a token is issued with no user, isn't supported. Anthropic-held credentials are the alternative, and they keep the consent step.

**3. Create a confidential client.** In your authorization server, create a client ID and secret for Claude.

**4. Register the redirect URI on that client:**

```text
https://claude.ai/api/mcp/auth_callback
```

**5. Plan for Claude Code separately.** The client that you create is shared by claude.ai on the web, Claude Desktop, Claude mobile and Cowork. Claude Code doesn't use it. Claude Code identifies itself with its own Client ID Metadata Document and uses a loopback redirect, so creating the confidential client doesn't cover Claude Code users.

**6. Enter the client in the developer portal.** Provide the client ID and the secret from step 3 when you submit the connector.